When Claude Science (beta) code needs more memory than the virtual machine on your own computer allows, increase the memory limit first. Once the limit is higher, tell Claude to make another attempt. You can recognize this problem by how the code fails, which is with either `failed: oom` or the words **Out of memory**.